An engineer at a company making an implantable pump argues that the trial should be judged on two main measurements, one for safety and one for whether the pump works. A colleague insists that only one is allowed.

Both have part of it right. The NIH/FDA clinical protocol template in the anthropics/healthcare clinical-trial-protocol skill advises that there should generally be just one primary endpoint, the measurement used to conclude that the study met its objective. That endpoint should be a clinically relevant, valid and reliable measure of the primary objective. Adding more primary endpoints may require an adjustment to the sample size calculations and the p-value threshold.

The template adds that this is not always the case, and its example fits the engineer's trial: many trials of medical devices have primary endpoints for both safety and effectiveness. The team can propose both and check whether the adjustments apply.